`client.Beta.Organization.Connectors.RBACRoles.List` is a beta method in the Anthropic Go SDK that lists the RBAC (role-based access control) roles for a single connector. Its arguments are a context, the `connectorID` string and an `anthropic.BetaOrganizationConnectorRBACRoleListParams` value. It calls GET /v1/organizations/connectors/{connector_id}/rbac_roles and returns `*pagination.PageCursor[anthropic.BetaConnectorRBACRole]` and an error. Given an SDK `client` and a `context.Context` named `ctx`:

```go
var params anthropic.BetaOrganizationConnectorRBACRoleListParams
roles, err := client.Beta.Organization.Connectors.RBACRoles.List(ctx, connectorID, params)
```